The `com.fasterxml.jackson.annotation` package supplies the two annotations that document a class-based tool in the Anthropic Java SDK. `@JsonClassDescription` goes on the class and describes the tool, while `@JsonPropertyDescription` goes on a public field and describes that parameter. A field may have an enum type, as `unit` does here. Tool classes must be top-level or `static` nested classes.

```java
import com.fasterxml.jackson.annotation.JsonClassDescription;
import com.fasterxml.jackson.annotation.JsonPropertyDescription;

enum Unit { CELSIUS, FAHRENHEIT }

@JsonClassDescription("Get the weather in a given location")
static class GetWeather {

    @JsonPropertyDescription("The city and state, e.g. San Francisco, CA")
    public String location;

    @JsonPropertyDescription("The unit of temperature")
    public Unit unit;
}
```